Say your Kubernetes deployment of self-hosted Claude Managed Agents regularly nears 128 simultaneous workflow agents per server, the limit under the default `scheduler.max_concurrent_turns`. Those agents come from dynamic workflows, the beta feature in which a script written by an agent launches many agents. The target is 4 vCPUs and 8 GiB per server, with 1 GiB more for Files API use. To apply it, open the server values file, find `server.resources`, and set the CPU through `requests.cpu` and the memory through `limits.memory`.